While reviewing a junior colleague's pull request, Wen finds the Zoom access token saved in the browser's localStorage and printed to the console for debugging. Both lines have to go.

The Zoom plugin's authentication-flows guide (Anthropic's knowledge-work-plugins repository) calls localStorage insecure for Zoom OAuth tokens and says that logging them leaks credentials. It recommends encrypting tokens at rest and using httpOnly secure cookies for web apps:

```javascript
// DO: Encrypt tokens at rest
const encrypted = encrypt(accessToken, process.env.ENCRYPTION_KEY);
await db.tokens.upsert({ userId, encrypted, expiresAt });

// DO: Use httpOnly secure cookies for web apps
res.cookie('zoom_session', sessionId, {
  httpOnly: true, secure: true, sameSite: 'strict', maxAge: 3600000
});

// DON'T: Store tokens in localStorage or log them
localStorage.setItem('zoom_token', token);  // INSECURE
console.log('Token:', accessToken);          // LEAKS CREDENTIALS
```

Wen asks for the first two patterns. The encrypted token is written to the database, and the `zoom_session` cookie holds a session ID.